# Configuration review: a Team plan Owner's proposal for Claude Science

An Owner on a Claude Team plan proposes settings in **Organization settings > Capabilities** for Claude Science, the set of plugins in Claude. The comments apply to Enterprise plans as well.

**Proposal**

- **Allow network egress**: on
- **Allow plugin-listed web requests**: on
- **Domain allowlist**: **None**
- **Additional allowed domains**: remove the package mirror's host

**Comment 1: plugin requests will work.** With both toggles on, cloud code can make the requests that a member's plugins list, even under **None**.

**Comment 2: package installs will not.** Setting **None** and leaving package sites out of **Additional allowed domains** is how an Owner blocks installs in the cloud. If members need R or packages there, keep **Allow network egress** on and change **None** to **Package managers only**.

**Comment 3: check the mirror.** Both domain settings also govern Cowork tasks and the virtual machine on members' computers. If members use the mirror there, its host should stay.

**Comment 4: updates need an Owner.** A site added by a plugin update waits until it is allowed, and anything using it may not work until then. When Claude can't reach it, a card may appear under the reply, and selecting **Review** there requires Owner access. After the sites are allowed, wait a minute and select **Try again**.

**Comment 5: the wait has limits.** It applies to cloud code, which may still reach the site early if network settings already name it. Code on a connected server, lab machine, or cluster may too, such as over SSH or with the sandbox off.